**Building a code reviewer on Claude Managed Agents in Python. Which arguments belong to the agent call and which to the session call?**

The agent is the reusable definition: `client.beta.agents.create` takes `name`, `model`, `system` and `tools`. The session call takes the `agent` reference, `environment_id`, `async_tools`, `title` and `resources`. Here `tools` and `resources` are lists you have built, and `environment` already exists:

```python
agent = client.beta.agents.create(
    name="Code Reviewer",
    model="claude-opus-5-6",
    system="You are a senior code reviewer.",
    tools=tools,
)

session = client.beta.sessions.create(
    agent={"type": "agent", "id": agent.id, "version": agent.version},
    environment_id=environment.id,
    async_tools={"type": "enabled"},
    title="Code review session",
    resources=resources,
)
```

Agents are persistent, so create the agent once during setup, store its ID and reuse it for each session instead of creating one in the request path.